Now and then, staff at a hotel concierge bot edit its standing instructions while guest chats are open, and the next request to Claude Fable 5.2 fails. The team wants those chats to continue.

Changing the system prompt, tools, or an earlier message invalidates the thinking blocks after the change, and the Messages API rejects the request by default. A beta setting makes it drop those blocks instead. Send the `thinking-binding-controls-2026-08-01` header and set this field:

```text
thinking.block_binding.prefix_mismatch_behavior = "drop_block"
```

Dropping can cost tokens. In Anthropic's testing, with earlier thinking dropped on every turn, Claude Fable 5.2 thought again and used more output tokens. That is the worst case, and the increase depends on how often the harness edits earlier turns. The team should measure output tokens on its own chats before relying on `"drop_block"`.